Customers of a custom-keyboard shop get build guides written by an agent, but the PHP script behind them exits at the very moment the agent needs permission for a step. The developer wrote `break` for any sign that the session had gone quiet.

Idle does not always mean finished in Claude Managed Agents. A `session.status_idle` event carries a stop reason, read in the PHP SDK (`beta` namespace) as `$event->stopReason->type`. The value `requires_action` means the session is waiting on the client, for example for a tool confirmation (the `allow` or `deny` reply to a paused call). The loop must keep streaming in that case.

```php
// Mistake: also leaves while the session waits for an answer
if ($event->type === 'session.status_idle') {
    break;
}

// Correct
if ($event->type === 'session.status_idle' && $event->stopReason->type !== 'requires_action') {
    break;
}
```

The paused call itself is answered at its own tool-use event, through `$client->beta->sessions->events->send()`.